**`anthropic-version` and `anthropic-beta` on Create Plugin Version**

The `anthropic-version` header is mandatory on a Create Plugin Version request whenever the request omits the beta header. A typical call to this Claude API endpoint, `POST /v1/organizations/plugins/{plugin_id}/versions`, sends the version header and no `anthropic-beta` header:

```bash
-H 'anthropic-version: 2026-10-21'
```

The header `anthropic-beta: ce-plugins-2026-09-01` is accepted but not required. Create Plugin Version belongs to the Plugins API, which only Claude Enterprise organizations can use; it is closed to Claude Platform (Claude Console) organizations and to organizations with HIPAA readiness enabled.